**The `whsec_` secret and where it appears**

`signing_secret` holds a secret prefixed with `whsec_`, which is created together with an organization webhook endpoint (Claude API, beta header `webhooks-2026-10-07`). It is used to verify the signature on each delivery before the event is trusted. Just two responses include the field: the one that creates the endpoint and the one that replaces the secret. Store the value securely when either response arrives.